**Which repository broke?**

Kwame builds an alerting tool for an agency whose client projects run on Claude Managed Agents (beta, Claude API). His first version searched error text for anything resembling a URL, and it missed often.

A structured field does the job. In `session.error` events from `GET /v1/sessions/{session_id}/events`, five error types concern repositories: `repository_authentication_error`, `repository_forbidden_error`, `repository_not_found_error`, `repository_checkout_error` and `repository_clone_error`. Each carries `message`, `retry_status` (what the client should do next) and `repository_url`, whose type is string or null.

On `repository_authentication_error`, `repository_url` holds the URL of the repository that could not be cloned, and it is null when the repository could not be identified. Kwame reads `error.repository_url` directly for all five types. Since the value can be null, his alert falls back to showing `message` alone in that case.